# How to write a multi-turn tool loop in Python for Claude on Amazon Bedrock

This procedure assumes helpers that you have written yourself: `add_user_message` and `add_assistant_message` append to the message list, `run_tools` executes the tools that Claude requested and returns result parts, and `get_current_datetime_schema` describes a datetime tool.

**Step 1: return everything from the chat helper.** Have the function that calls Claude hand back a single dictionary holding the content parts, the stop reason (why Claude stopped generating) and the text.

```python
def chat(messages, tools=None, system=None, **kwargs):
    # ... existing code ...

    return {
        "parts": parts,
        "stop_reason": response["stopReason"],
        "text": "\n".join([p["text"] for p in parts if "text" in p])
    }
```

**Step 2: write the loop.**

```python
def run_conversation(messages):
    while True:
        result = chat(messages, tools=[get_current_datetime_schema])

        add_assistant_message(messages, result["parts"])
        print(result["text"])

        if result["stop_reason"] != "tool_use":
            break

        tool_result_parts = run_tools(result["parts"])
        add_user_message(messages, tool_result_parts)

    return messages
```

**Step 3: keep the order and the roles.** Every iteration sends the current messages, records the reply and only then examines the stop reason. Because `add_assistant_message` comes ahead of the `if`, all parts of the response are stored as an assistant message whether the loop continues or ends. Tool results travel the other way: they go back to Claude in a user message.

**Step 4: know the exit rule.** The loop runs tools and goes around again only while the stop reason equals `"tool_use"`. Any other value triggers `break`, and the function returns the message history.